**Which Python does our Docker image and CI matrix need before we adopt Anthropic's 1.x Python client?**

Python 3.10 or newer. That is the minimum version for the `anthropic` Python SDK 1.x, so a project whose floor is still Python 3.9 has to raise it as part of the move from 0.x.

A 3.9 floor can be declared in several places. Search your manifests, CI config, `tox.ini`, `noxfile.py`, `.python-version` and `Dockerfile` for these strings:

- `requires-python`
- `python_requires`
- `python-version`
- `py39`
- `3.9`

Run the same search again when you finish, to confirm that nothing still points at 3.9.